Scoring a retrieval augmented generation (RAG) system on its final answers requires a true-or-false decision for every test question. Anthropic's Claude Cookbook guide on RAG (July 2, 2024) gets that decision from a second model, which reads the answer that the pipeline produced alongside a reference answer. These two texts are labeled Generated Answer and Correct Answer. The grading model writes out its reasons and then a boolean result:

```
<content><explanation>...</explanation><is_correct>false</is_correct></content>
```

A passing answer receives `true` in `is_correct` instead. This grading model is the judge of the guide's end-to-end evaluation, a role that Claude 3.5 Sonnet filled in the recorded results.